An operations manager runs a scheduled task every morning in Claude Desktop on third-party (3P), and months of runs have piled up. He wants the space back but fears for the spreadsheets in a folder that he connected.

The **Storage** window (Claude Desktop 3.6556.1 or later, opened with `/storage` in the Claude or Code tab) handles this. For chats and tasks, it deletes inactive ones, including runs of scheduled tasks and inactive chats and tasks of a project that is in use. With them go the files, live artifacts, designs, and slide decks that the app's automatic deletion of idle sessions deletes with a chat or task. Pinned sessions are excluded.

Other files stay, such as a task's live artifacts, designs, and slide decks, the rest of `~/Claude/`, and files in folders that the user connected. His spreadsheets remain. The deletions can't be undone.